Two functions are ready in a fitness studio's Go app, one listing classes and one counting open spots, and both have been wrapped as tools. What remains is handing them to Claude together with a member's question, without writing code to shuttle calls and results back and forth.

`client.Beta.Messages.NewToolRunner` creates the SDK's tool runner, a beta helper that runs tools and manages conversation state. It takes a `[]anthropic.BetaTool` slice and an `anthropic.BetaToolRunnerParams`, whose `BetaMessageNewParams` field carries `Model`, `MaxTokens` and `Messages`:

```go
runner := client.Beta.Messages.NewToolRunner(
	[]anthropic.BetaTool{listClasses, countSpots},
	anthropic.BetaToolRunnerParams{
		BetaMessageNewParams: anthropic.BetaMessageNewParams{
			Model:     anthropic.ModelClaudeOpus5_6,
			MaxTokens: 1024,
			Messages: []anthropic.BetaMessageParam{
				anthropic.NewBetaUserMessage(anthropic.NewBetaTextBlock(
					"Is there room in tonight's yoga class?",
				)),
			},
		},
	},
)
```

The member's question is a text block from `anthropic.NewBetaTextBlock` wrapped in `anthropic.NewBetaUserMessage`. If the studio later wants human approval before a tool runs, the manual loop is the right choice instead.